**Same credential for revoking and for reading usage?**

*Claude Platform OAuth, linked billing. Can one credential both unlink a customer at `auth.claude.com` and pull their usage into my back end?*

Those two jobs call for different credentials in the Claude Platform OAuth beta.

Unlinking through `auth.claude.com` relies on your OAuth app's client authentication. One form of that is a client assertion, a JWT for your app's **Expected audience**. Anthropic's samples read the assertion from a file whose path is in the `CLIENT_ASSERTION_FILE` environment variable, or have you paste one over the `YOUR_CLIENT_ASSERTION_JWT` placeholder.

Reading linked customers' usage from your back end requires an Admin API credential. If your service does both jobs, provision it with the app's client authentication and an Admin API credential.